**Which permission reads the Activity Feed?**

*I only want to pull our organization's activity events from Anthropic's Compliance API. Do I need one particular kind of key for that?*

The scope is what counts. Any key that has `read:compliance_activities` can read organization-wide activity events from the Activity Feed:

```
GET /v1/compliance/activities
```

Two key types work with the feed. A Compliance Access Key (`sk-ant-api01-...`) is created in claude.ai and holds the scopes selected at creation. A Console Admin API key (`sk-ant-admin01-...`) is created in the Claude Console and has no selectable scopes; its scopes depend on when it was created. A Claude API key (`sk-ant-api03-...`), used for calling models, and an Analytics API key don't work with the Compliance API.